For any tool that can return `tool_reference` blocks, the safe pattern in the Claude Messages API has two parts: let the tool finish and answer the call once with a final result, and leave text, images and documents out of that result. This prevents the 400 error `cannot be mixed with other content`. The message changes when async tools are involved. If the mixed content sits in a result marked `status: "running"`, or in a late result sent after an earlier result of the same call, the API reports ``a `tool_result` that holds a `tool_reference` block`` instead.